# Tool permissions for plugin MCP servers in Claude Desktop on 3P

An administrator assigns the tools of a plugin's remote MCP server one of three values: `"allow"`, `"ask"`, or `"blocked"`. Either of two keys can carry them, and both identify the server by its name exactly as the plugin's `.mcp.json` declares it. The first is `orgPluginSettings`, where the server is added by name. The second is a `managedMcpServers` entry with `"transport": "policy-only"`, the server's `name`, and a `toolPolicy`. Such an entry connects to nothing, and once it exists Claude Desktop ignores `orgPluginSettings` for that server.

The restrictive values reach widely. `"ask"` and `"blocked"` apply to every plugin's server of that name, and a regular `managedMcpServers` entry matching the plugin's server by URL or name can set them as well.

The permissive value is conditional. For a marketplace plugin, `"allow"` removes the approval prompt only when five things hold together:

1. The marketplace is listed in `allowedPluginMarketplaces`.
2. The session is in the Claude tab, which includes a scheduled run with nobody at the computer.
3. The session is in **Manual**. In **Auto**, each call is still reviewed by the safety classifier.
4. No `"ask"` or `"blocked"` value covers the tool. On these servers, a wildcard `"ask"` or `"blocked"` outranks an exact `"allow"`.
5. The device's own Claude Code managed settings don't replace the organization's plugin server lists.

One warning goes with `"allow"`: it is matched against the server's name and not its address. It therefore covers a server of that name in every plugin from the organization's marketplaces. Setting `allowedPluginMcpServers` limits the addresses that plugin servers can use.